**Getting an issuer, service account and rule without writing API calls**

An AKS (Azure Kubernetes Service) workload that authenticates to the Claude API with Microsoft Entra tokens needs three Anthropic resources: a federation issuer, a service account and a federation rule. The Claude Console can create all of them in a guided flow. One choice needs attention when the tokens are v2.0: pick **v2.0 (login.microsoftonline.com)** under **Token issuer**, because the preselected v1 serves tenants with existing registrations that emit v1.0 tokens. To begin, open `platform.claude.com/keys/workload-identity`, click **Connect workload**, and select the **Microsoft Entra** tile.